**Tracing a change to organization-wide mobile access**

A user's blocked attempt to open an organization in a Claude Mobile app leaves no log entry, but a change to the organization's Mobile app restriction setting does on Enterprise plans. In the Compliance API, the event to look for is `claude_organization_settings_updated`. In audit logs, the change appears as `org_managed_mobile_apps_enabled`, `org_managed_mobile_apps_disabled`, `org_public_mobile_apps_enabled`, or `org_public_mobile_apps_disabled`.